An infrastructure engineer operates machines that run Claude Code sessions against a very large repository. The clones on those machines are often out of date, and the first push of each new branch uploaded the whole tree even when only a few commits were new.

The fix is in the Claude Code self-hosted runner's git configuration option:

```bash
claude self-hosted-runner --configure-git
```

Claude Code 2.1.257 (September 1, 2026) improved `--configure-git` to also enable git push negotiation. With negotiation on, the first push of a new branch from a stale clone uploads only the new commits instead of the whole tree. The engineer's symptom matches that case exactly, a new branch pushed for the first time from an outdated clone, so she uses the flag with version 2.1.257 or later.